**Leaving the thread for a while so a quote can arrive**

An insurance brokerage assistant requests carrier quotes through async tools, and a quote is still outstanding when its message thread (beta `message-threads-2026-08-12`) reaches the threshold compaction trigger (beta `compact-2026-01-12`). Normally the assistant would create a new thread from the `compaction` block, the API's summary of the conversation. A thread made from this block can't accept the quote.

The assistant instead sends the full conversation with no `thread` field. The `compact_20260112` edit stays on the request, the earlier messages stay in place, and the block goes after them. Requests continue in this form until a later `compaction` block has a summary and no call is running at it, which means no call's latest `tool_result` shows `status: "running"`. From that later block, the assistant sends a create request and continues the new thread from its first response `id`.